**Our org has its own encryption key, so everything Claude Code sends is under it no matter how we connect. Right?**

Not quite, because the connection route matters for one category of data. When Claude Code reaches Claude through an LLM gateway or proxy, meaning `ANTHROPIC_BASE_URL` is set to a custom value, customer-managed encryption keys (CMEK) on Claude Platform do not apply to Claude Code's operational telemetry. That telemetry counts as data encrypted with Anthropic's key. If you don't want it sent, turn it off with an environment variable in the environment where Claude Code runs:

```bash
export DISABLE_TELEMETRY=1
```

The variable name is `DISABLE_TELEMETRY`, and the value that turns the telemetry off is `1`.